Tomás, a contract developer, submits his first fix to the claude-for-financial-advisors repository on GitHub. A bot leaves a comment, one check has not passed, and he is unsure what it wants from him.

The bot is CLA Assistant. The first time someone opens a pull request on Anthropic's Claude for Financial Advisors repository, it comments with a link to the CLA, kept in CLA.md, and asks the contributor to confirm. Tomás makes the check pass by replying with this exact sentence:

```
I have read the CLA Document and I hereby sign the CLA
```

Signing is a one-time step, so his later pull requests will not require it again. Passing the check does not guarantee a reply, however, because the repository is not actively maintained or monitored.